**Sign out of a claude.ai connector that I use in Claude Code: same as any other MCP server?**

No, a claude.ai connector is handled on the claude.ai website. To sign out of one, go to https://claude.ai/customize/connectors and disconnect it there. That differs from the route for an ordinary OAuth MCP server in Claude Code, where you open `/mcp`, select the server and choose **Clear authentication** to delete its stored tokens. For a connector that comes from claude.ai, the disconnect action on the connectors page is the way to end the sign-in.